`/ship didn't start:` and `/steward didn't start:` are the opening words of messages from Claude Code's commands for opening a pull request (`/ship`) and watching an open one (`/steward`). The text that follows the colon says what to check. Plan mode is one example: if the session is in plan mode, leave it and then run the command again.